# Glossary: five Claude prompt caching terms for long conversations

These terms apply to prompt caching on the Claude Messages API, where `cache_control` lets the API resume from a prompt prefix it has already processed. The cache breakpoint is the block where that prefix ends.

**Mid-conversation system message.** A message with `{"role": "system"}` appended to an ongoing conversation on a model that supports it. It delivers a change while the tools and the top-level system prompt stay as first sent, so the cached prefix continues to match. A new instruction travels as the message's text.

**`tool_addition` block.** The other thing such a message can carry: a tool definition, either for a new tool or as a changed definition of an existing one. It requires the `inline-tools-2026-09-15` beta header and a platform that accepts it. Under some conditions it still causes a cache miss.

**`cache_read_input_tokens`.** A `usage` field that counts tokens ahead of the breakpoint that were already cached and were retrieved for this request.

**`cache_creation_input_tokens`.** A `usage` field that counts tokens ahead of the breakpoint that are being written to the cache now.

**`input_tokens`.** A `usage` field that counts tokens after the last breakpoint. They are not eligible for the cache.

One request shows the last three terms together. It reads 100,000 tokens from the cache, writes nothing new, and ends with a 50-token user message after the breakpoint:

| Field | Value |
| --- | --- |
| `cache_read_input_tokens` | 100,000 |
| `cache_creation_input_tokens` | 0 |
| `input_tokens` | 50 |

The request processed 100,050 input tokens.